When a game studio shut down an internal prototype, its tools programmer was asked to retire the account that had been set up for it in the studio's Claude organization. She expected to send a delete request, but the operation among the beta Service Accounts endpoints of the Claude API is called Archive Service Account, and it uses **POST**. The path is the account's own path with `/archive` added at the end:

```
POST /v1/organizations/service_accounts/{service_account_id}/archive
```

She fills in `{service_account_id}` with the ID of the service account to be archived. The call requires an OAuth access token with the `org:admin` scope, so the studio's Admin API key cannot be used, as such keys are not accepted on this endpoint. She can get the token from a workload identity federation rule or by running `ant auth login --scope org:admin`.